**Which IPs do I allowlist for Inference hooks? And can I drop signature checks once the firewall is set?**

Calls to your AI security server, the endpoint that returns verdicts for Claude Enterprise Inference hooks, come from two blocks:

- `160.79.104.0/21`
- `153.61.216.0/21`

They belong to Anthropic's published outbound IP ranges. Use these blocks. The inbound ranges published alongside them don't cover all of those addresses.

Keep verifying signatures. An allowlist shrinks your server's exposure, but those blocks also carry Anthropic egress traffic unrelated to Inference hooks, so the source address can't replace verification. Continue to check the `webhook-signature` header against your organization's signing secret.